Optibot Code Review is set up in Claude Code through plain-language requests to Claude. The plugin's listing gives two setup prompts:

```
log in to optibot
create an optibot API key for CI
```

The first asks to log in, and the second asks for an API key for CI. Optibot supports interactive login with OAuth and API keys for headless environments like GitHub Actions.